**I invited Claude to our private leadership channel last week. I assumed that means it can now quote from that channel when I ask it in #general. Why won't it?**

That assumption is the problem. Claude Tag, Claude working in a Slack workspace, can read private channels and DMs only from inside them. Inviting it to the private channel lets it work there, on tasks you hand it in that channel. The channel's contents still stay unreadable from every other channel and from any DM, including #general. To have Claude work with material from the private channel, ask it in that private channel itself.